**Default thinking: how often models used it**

Default thinking applies when a Claude API request sets no thinking option, and in Anthropic's 20-issue triage job the models then thought on only part of their requests. Claude Sonnet 5.5 did so in 38% of requests in its 5-minute-cache, no-pause sessions. Claude Sonnet 5 did so in 41 of 121 requests with prompt caching off and 40 of 120 with it on. On the same job, Claude Opus 5.5 at its default `medium` effort used thinking in 79% of requests.